**Q: Can I tell the Claude Agent SDK what to keep when it summarizes old history? Is there a special heading it needs?**

Yes, and no special heading is required. Compaction, the step that summarizes older messages, reads your project's CLAUDE.md like any other context. Add a section that says what to preserve. The compactor matches on intent, so any clear label works as the header:

```markdown
# Summary instructions

When summarizing this conversation, always preserve:
- The current task objective and acceptance criteria
- File paths that have been read or modified
- Test results and error messages
- Decisions made and the reasoning behind them
```

The SDK loads CLAUDE.md through the `settingSources` option.